**Q: New to this. What are the main building blocks in the cwc-long-running-agents repo?**

Three primitives make up what anthropics/cwc-long-running-agents calls the quality loop. The first is the Default-FAIL contract, under which every criterion starts `false` and the agent can't mark it passing without opening evidence first. The second is the fresh-context evaluator, a separate agent with no Write/Edit tools that grades the work from a context window that never saw the build. The third is the agent-maintained handoff, in which the agent writes its own progress notes and commits to git so the next session picks up cleanly. Beyond those three, the repo includes two operator-control hooks for when you want to watch or intervene.